The Voltn connector for Claude lists tools for shares and for deposit links, the links used to request files from third parties on the Voltn file sharing platform. For shares, its Claude marketplace listing names `list_shares` and `revoke_share`. For deposit links and file requests, it names `create_deposit_link`, `list_deposit_links`, `revoke_deposit_link` and `request_files_by_email`.